**To shave latency, can I post the prompt right after creating a Claude Managed Agents session and attach the stream a moment later? (Rust)**

No, reverse those two steps. In the Rust SDK, where Managed Agents is a beta feature under `client.beta()`, the stream is a live subscription. It carries only events that happen after you open it, so anything the agent emits before you attach never shows up on it. Open the stream, then send the first user message:

```rust
use anthropic::types::beta::sessions::events::{BetaManagedAgentsEventParams, EventSendParams};

let events = client.beta().sessions().events();
let mut stream = events.stream(&session.id).await?;

let prompt = BetaManagedAgentsEventParams::user_message("List the files in the working directory");
events.send(EventSendParams::builder().session_id(&session.id).events([prompt]).build()).await?;
```

Past events are still readable through `events.list(&session.id).auto_pager()`, which is how you catch up after reopening a dropped stream.